**Which tool-list differences does the preserved-thinking check actually tolerate?**

Two are safe. The Claude API's prefix check, which confirms on models such as Claude Fable 5.1 that nothing ahead of a replayed `thinking` block has changed, ignores tool order: the same definitions in a different sequence pass. It also leaves out any tool marked `defer_loading: true`, for as long as nothing has referenced that tool. The second exemption is conditional, and it ends when something references the deferred tool. Other differences do break the check. Editing a tool's description or `input_schema` is reported as `tool_schema_changed`, and adding or removing a plain tool is reported as `tool_set_changed`.